After a routine gateway upgrade, an agency's freelancers found extra tool servers connected in Claude Code, ones meant for permanent staff. Raúl, the administrator, had not edited any policy.

The Claude apps gateway was running with `policy_mode: layered`, which applies every policy that matches a user. From gateway v2.1.321, the MCP servers listed under `managedMcpServers` add up by name across those policies. An upgrade alone can therefore give users more servers, along with the credentials in those servers' `headers`.

Raúl can stop the inheritance by setting `managedMcpServers` to `{}` in a policy's `cli` or `code` block. That block then takes no servers from the policies below it in the list:

```yaml
managed:
  policy_mode: layered
  policies:
    - match: { groups: [freelancers] }
      cli:
        managedMcpServers: {}
```

Position matters, so he lists this policy above the ones that define the staff servers.